A holding company's developer pulls Claude costs per project for four subsidiaries with the parent organization's key. The request fails with `400`. One subsidiary, it turns out, has no access to project tags, the key-and-value labels on projects.

In the Usage and Cost Analytics API (project reporting is in beta, header `analytics-usage-cost-2026-08-24`), grouping or filtering by project with a parent's key returns `400` if any organization that the request reads lacks access to project tags. The fix is to list the other organizations, here the three with access, in `organization_ids`.

| Client | Spelling |
| --- | --- |
| curl | `organization_ids[]` |
| Java | `organizationIds` |
| PHP | `organizationIDs` |
| C# | `OrganizationIds` |
| Go | `OrganizationIDs` |

The other rules for parent organizations still apply to the narrowed request.